`ReviewExpiryDays` defaults to "2555", about 7 years, and accepts 1 to 9999. It drives the Enterprise Frontier Safeguards (EFS) bucket's lifecycle rule on the `review-` prefix, counting from when a file is written or replaced. An expired, replaced or deleted file then stays as a noncurrent version for the same number of days, at most 3 for a summary, unless all its versions are deleted. Files expire even mid-review, so choose at least 8 days more than the time to respond to a case (ask Anthropic). Lowering the number can expire existing files and remove earlier versions.